# Troubleshooting: things that stop loading in Claude Code after a managed settings rollout

Managed settings are Claude Code policy controlled by a platform or IT admin. Several keys change what a session loads.

**A skill or subagent checked into the repo is missing.**
Look for `"strictPluginOnlyCustomization": ["skills", "agents"]` in the managed policy. It blocks skills and agents located in a repo's `.claude/` folder or in a home directory, two places that the marketplace allowlist (`strictKnownMarketplaces`) and the sideload block (`disableSideloadFlags`) leave uncovered. The fix is to share the skill or subagent through a plugin in the approved marketplace.

**Some skills still work while others have gone.**
That is expected under the same key. Claude Code keeps loading bundled skills, built-in agents, and skills and agents supplied by the managed policy directory or by plugins, with skills-directory plugins excepted.

**A custom slash command has disappeared.**
`strictPluginOnlyCustomization` is again the cause if the command lives in `.claude/commands/` or `.claude/skills/`, whether the folder belongs to the repo or to the engineer.

**A server in `.mcp.json` does not load, or `claude mcp add` refuses it.**
The organization has probably set `allowedMcpServers` with `allowManagedMcpServersOnly`, which form a managed MCP allowlist. Only a server that matches the list is loaded from `.mcp.json` or accepted by `claude mcp add`.

**Claude in Chrome loads although it is not on the allowlist.**
Built-in servers skip the allowlist. An admin blocks one with a `deniedMcpServers` entry.

**The policy delivered by MDM seems to have no effect.**
Check the admin console. Claude Code by default takes policy from the first managed source that delivers a policy key, and it looks at the admin console first. One policy key set there makes Claude Code ignore the MDM copy, with no warning shown. Only the keys read from every source escape this.